**Recommended CLAUDE.md sections in claude-md-improver**

The claude-md-improver skill, part of Anthropic's claude-md-management plugin, has a templates reference that recommends eight possible sections for a CLAUDE.md file: Commands, Architecture, Key Files, Code Style, Environment, Testing, Gotchas and Workflow. The list is a set of options and not a checklist. Its guidance reads: "Use only the sections relevant to the project. Not all sections are needed."